Jonas tests his weather chatbot by asking about alerts in one state and then typing "and what about tomorrow?". The bot has no idea what he means, because his TypeScript code sends only the latest line to Claude and discards everything earlier.

The TypeScript version of the Model Context Protocol (MCP) "Build an MCP client" tutorial avoids this by keeping state in an `MCPClient` class. Among its fields are:

```typescript
private mcp: Client;
private transport: StdioClientTransport | null = null;
private tools: Anthropic.Tool[] = [];
private messages: Anthropic.MessageParam[] = [];
```

The `mcp` and `transport` fields make up the connection to the server, using classes from the TypeScript MCP SDK 2.0.0 or higher. The `tools` field stores the tool definitions in the Anthropic SDK's type. The field Jonas was missing is `messages`: it holds the conversation, which is what lets Claude (`claude-haiku-5-5` in the tutorial) answer follow-up questions.